Does an AI policy bind contractors or only certain roles? Does it reach all AI, only generative AI, or particular vendors? Which data falls inside it? Those questions about people, tools and data belong under Scope. A neighboring set, namely which uses are approved categories, which are red lines and which are "ask first" cases, belongs under Permitted and prohibited uses. These are the first two options on the scope checklist of policy-starter, a skill in the ai-governance-legal plugin of Anthropic's claude-for-legal GitHub repository.